**A changed default after a model swap**

The team behind a code review bot changed one string, moving from Claude Sonnet 5.5 to Claude Sonnet 5.6 on the Claude API. No request failed, but the reviews read differently than before. The team had never told the model how hard to work on each request and had always relied on the default.

That setting is called effort, and its default differs between the two models. Claude Sonnet 5.5 defaults to `high` effort. Claude Sonnet 5.6 defaults to `medium`. A request that leaves effort unset therefore drops a level after the switch, and the API returns no error about it.

To stay at `high` on Claude Sonnet 5.6, the team sets the effort level explicitly. The same level doesn't mean the same amount of thinking on each model, so they also try several levels on their own pull requests before settling on one.